"It's saved, so how do I start it?" asks the volunteer who looks after a chess club's tournament software. She has the Claude API Java quickstart program in `src/main/java/QuickStart.java` and wants one answer from Claude before building a game recap feature.

The command depends on which build file the project has. With Gradle, where `build.gradle.kts` applies the `application` plugin and sets `mainClass = "QuickStart"`, she runs:

```bash
gradle run
```

With Maven and a `pom.xml`, the main class is named on the command line:

```bash
mvn compile exec:java -Dexec.mainClass=QuickStart
```

Both routes need a JDK, version 25 or later, and the chosen build tool on her `PATH`. The build file declares the Anthropic Java SDK, `com.anthropic:anthropic-java` (3.27.0 in the quickstart; Maven Central lists the current version). She also needs credentials, either from `ant auth login` or in `ANTHROPIC_API_KEY`.